**Q: New here. When I give Claude my tools through the API, does Claude run them itself?**

In traditional tool calling, your application runs them. You call `messages.create` with the query and the tool definitions. When the model stops with a `tool_use` stop reason, you execute the requested tool, add its output to the messages and call the model again.

The baseline in the Claude Cookbook's Programmatic Tool Calling tutorial (November 24, 2025) loops this way in Python, calling `client.beta.messages.create` with `claude-sonnet-4-6` and `betas=["advanced-tool-use-2025-11-20"]`. It first appends the assistant's response, then wraps each output like this, where `block` is the tool use block and `result` is the tool's return value:

```python
{"type": "tool_result", "tool_use_id": block.id, "content": str(result)}
```

Those results go into one user message. The loop returns its final answer on `end_turn`.